`GET /v1/models` and `GET /v1/models/{model_id}` are the list call and the single-model call of the Models API on Claude Platform. On March 18, 2026, both began returning three model capability fields: `max_input_tokens`, `max_tokens` and a `capabilities` object.

```
GET /v1/models
GET /v1/models/{model_id}
```

With these fields, a developer could query the API to discover what each model supported.